Git commands are among the things Claude can request with the Claude API's bash tool. A typical line checks the repository status, stages changes and commits them:

```bash
git status && git add . && git commit -m "message"
```

The application runs it in the bash session it owns. Beyond everyday version control, Git can serve long-running agent workflows as a checkpoint-and-recovery mechanism.